**The Two Tools of Ask Analytics Compared**

Rystad Energy's analytics library becomes searchable from Claude through Ask Analytics, a connector found on the Claude marketplace. Its job is to carry Rystad's latest research, insights and data commentary into Claude, and it exposes two tools:

```
get_latest_sync_date
get_relevant_documents
```

The marketplace listing describes two capabilities, and the tool names line up with them.

| | Document search | Sync reporting |
|---|---|---|
| Matching tool name | `get_relevant_documents` | `get_latest_sync_date` |
| Question it answers | Which Rystad documents bear on this topic? | How current is the material? |
| What it does | Finds relevant documents by query, with date filters available as an option | Reports when the library was last synced |
| What the user learns | The key content and metadata of the documents found | The time of the most recent sync |

One capability concerns individual documents, while the other concerns the state of the library as a whole. A search supplies the substance of Rystad's analysis, and the last sync date indicates how fresh the searched material is.

Neither capability writes anything. The connector as a whole is read-only, so data in a user's Rystad account is never changed by it.